A company selling 3D printers wants an unusual review of its troubleshooting agent's past conversations. The team has its own analysis prompts, wants different models of its choosing involved, and intends to decide for itself what happens to the findings.

The built-in Dreams feature of Claude Managed Agents, in research preview on the Claude API, takes a memory store (the agent's saved notes) plus 1 to 100 sessions and produces a reorganized store, steered by a supported model and optional `instructions`. Developers who need more control than that can build their own dream.

The Claude Cookbook recipe "Dreaming with a dynamic workflow" shows how, at https://platform.claude.com/cookbook/managed-agents-cma-dreaming-with-a-dynamic-workflow. In a self-built dream, the printer team selects the prompts and the models, and it decides three things: when the dream runs, which transcripts it reads, and what it does with them.